A high school chemistry teacher generates a lab safety slide by script. Every point shows two dots in front of it, and her attempt to separate the points left huge gaps.

According to the `pptx` skill in Anthropic's anthropics/skills repository, lists in the `pptxgenjs` library follow three rules. First, each item gets `bullet: true`, and the text never contains a literal `•`, which renders double bullets. Second, when the items are passed as an array, `breakLine: true` is set on every item except the last. Third, space between bulleted paragraphs comes from `paraSpaceAfter`. Using `lineSpacing` for that purpose creates huge gaps. For the teacher, the repair is to delete the typed dots, check the `breakLine` settings, and replace `lineSpacing` with `paraSpaceAfter`.